An editor at a trade magazine, Grace, uses an AI agent to draft articles with cited figures. She has heard of a second agent checking code and wonders whether the idea applies to prose.

It does. Anthropic's article "Building multi-agent systems: When and how to use them" lists four uses where verification subagents, dedicated agents that test or validate the main agent's work, are effective:

- **Quality assurance:** running test suites, linting code, validating outputs against schemas.
- **Compliance checking:** verifying documents meet policy requirements, checking outputs against rules.
- **Output validation:** confirming generated content meets specifications before delivery.
- **Factual verification:** having a separate agent verify claims or citations in generated content.

These work because verification needs little context transfer. Grace uses the last two: one check of the draft's claims and citations, and one against the magazine's article specifications before delivery.